A List Project Tag Keys response, from the Claude Enterprise project tags beta, has a `data` array and a `next_page` field. It contains up to 20 tag keys unless you request more. Every entry carries six fields: `type`, `id`, `key`, `allow_any_value`, `created_at` and `archived_at`. One entry looks like this:

```json
{
  "type": "project_tag_key",
  "id": "tkey_011CApj74oBi3YEPAowfXi4W",
  "key": "cost_code",
  "allow_any_value": false,
  "created_at": "2026-11-06T18:02:00Z",
  "archived_at": null
}
```